Why would a log show the same Claude API request twice when the application sent it once? The Anthropic SDK retries automatically, and every attempt passes through the full set of request hooks before it reaches the HTTP client. A call that is retried once makes two attempts, so it is logged twice, and a timing hook reports two durations. These hooks are the SDK's middleware. They sit between the SDK and the HTTP client, inside the retry loop.